Movement on screen makes it hard for Samira, a data analyst, to concentrate. While Claude Code works, the spinning indicator and shimmering text keep pulling her eyes away from the spreadsheet beside it, so she has taken to covering the terminal with another window.

The `prefersReducedMotion` setting solves this directly. When it is `true`, Claude Code reduces or turns off interface animations such as the spinner, shimmer, and flash effects. It is a Boolean that defaults to `false`, which is the same as leaving it unset and means Claude Code shows its animations.

Samira can run `/config` and switch on **Reduce motion**, or add the key to any settings file, for example her user file at `~/.claude/settings.json`:

```json
{
  "prefersReducedMotion": true
}
```